**What format do entries take in Claude Code's `prependPlugins` and `appendPlugins`? Can I put any plugin in there from managed settings?**

Both keys, which order managed plugins' mods before or after the mods a user installs, take an array of strings in the form `plugin-name@marketplace-name`. An entry is the plugin's name and its marketplace's name joined by `@`, for example:

```json
{
  "appendPlugins": ["acme-audit@acme-tools"]
}
```

Neither key has a default value; both are unset until you add them. Not every plugin qualifies, though. In managed settings, Claude Code skips a listed id when its plugin doesn't count as your organization's, and that rule covers both lists. If you set `prependPlugins` there, include `sec-default@builtin` to keep the built-in guard.